`commandPrinted` and `commandFailed` are two fields in the result of `claude plugin install --json` in Claude Code. They report how a `command` source ran, meaning a marketplace entry that runs a command to install its plugin. `commandPrinted` is `true` when the install succeeded and the source's command wrote to stderr. `commandFailed` is `true` when that command exited with an error, was killed by a signal, or timed out. Neither field is available before Claude Code v2.1.330.